# Sweep Mode and Direct Query Mode in policy-monitor: A Comparison

The policy-monitor skill in the ai-governance-legal plugin (from Anthropic's claude-for-legal repository) compares a company's AI policy with its practice in two modes. Both run through one command:

```
/ai-governance-legal:policy-monitor
/ai-governance-legal:policy-monitor "We want to use AI to automatically flag expense reports for review"
```

| | Sweep mode | Direct query mode |
|---|---|---|
| Selected by | No argument, `--sweep`, or a scheduled trigger | A description of a proposed AI practice as the argument |
| Material examined | Files in the outputs folder since the last sweep | The proposed practice |
| Comparison | Approved practices extracted from each file, diffed against current policy commitments and the use case registry | A diff against the policy on use case coverage, automation level, affected parties, disclosure, vendor data use and oversight |
| Report | For each gap, a quote of the current policy, a description of the gap and draft language | What is covered, missing or conflicting, with suggested language for each gap and a timing recommendation |
| Registry handling | Flags use cases in the outputs that are not yet registered | Supplies a registry entry if one is needed |

The use case registry in this table is the plugin's record of approved, conditional and never use cases.

Ordinary phrasing is also meant to invoke the skill. Its listed triggers are "policy sweep", "does our AI policy cover this", "we want to start doing X — does the policy need updating" and "run the policy monitor", along with a recurring schedule.

Both modes rest on one premise. According to the skill, few policy documents fall behind practice as fast as AI policies do, since the field changes quickly, use cases multiply and each approved AI impact assessment or triage result adds a commitment. Each mode therefore delivers the same two things: the gap and suggested policy language.